# Briefing: what `anthropic_beta_bedrock_memory_store` returns

**Subject.** `anthropic_beta_bedrock_memory_store` is a data source in the public-beta Anthropic Terraform provider. It retrieves a memory store, a named container for agent memories, on Amazon Bedrock. Its ten read-only attributes can be sorted by purpose.

**Description of the store.** `name` is the label meant for people to read. `description` is free text explaining what the store contains. `metadata` is a Map of String whose key-value pairs are for the user's own purposes.

**Times.** `created_at` records creation, `archived_at` records archiving, and `updated_at` records the most recent change. The first archiving of a store also sets `updated_at`, and only that first one does.

**Storage.** `backend` tells where the memories are kept, and its value never changes. The nested schema for `backend` contains only `managed`, which has no listed fields.

**Identity.** `id`, `resource_arn` and `created_by` complete the set, giving the store's ID, the store's ARN and the caller that created it.

**Unset values differ by attribute.** A missing description is an empty string, while a store that has not been archived has a null `archived_at`. A configuration therefore tests the two differently:

```hcl
data "anthropic_beta_bedrock_memory_store" "store" {
  memory_store_id = "memstore_..."
}

output "is_archived" {
  value = data.anthropic_beta_bedrock_memory_store.store.archived_at != null
}

output "has_description" {
  value = data.anthropic_beta_bedrock_memory_store.store.description != ""
}
```

Comparing `description` with null would not detect an unset description, because the attribute holds an empty string in that case.